**To tidy up conversation history, I filter out Claude's thinking blocks that have no text in them. Harmless, right?**

Remove that filter. An empty `thinking` field is the normal result of `display: "omitted"`, a setting of the Claude API `thinking` parameter that controls what each `thinking` block returns. It is the default on Claude 4.7 and later models and on Claude Mythos Preview, so a model such as Claude Opus 5.6 returns empty thinking text unless you request otherwise.

The block must still be passed back to the API even when its `thinking` field is empty. The simplest method is to send the response's `content` array unchanged as the `assistant` message in the next request. If you'd like readable text in those blocks, set `display: "summarized"` to receive a summary of the thinking.